**How did Cyera's sales team use Claude for prospecting and outreach?**

At the cybersecurity company Cyera, business development representatives (BDRs) used Claude in two steps, according to Anthropic's Cyera case study. First, they built targeted prospect lists for upcoming events and for webinar follow-ups. Then they drafted the outreach with a skill that had been built from the team's top performers. The resulting intros, described as ones that "memorialize the best work from the best BDRs," reached Gmail in minutes instead of hours. The workflow followed a shape that the case study saw across Cyera: an agent takes the repetitive first pass, and a person reviews the work before anything ships.